**Decision guide: Claude Code stopped, so what is the next move?**

Read the message and match it to one of the cases below. They hold for the Claude Code CLI, the Desktop app and cloud sessions.

**If the message says your session expired, sign in again.** The text is `Your Claude session has expired. Sign in again to continue (claude auth login).` Run:

```bash
claude auth login
```

**If one MCP server is blocked, reconnect it.** The message `blocked by an unexpected stop earlier in this session (reconnect via /mcp)` belongs to stdio servers that exit or fail to start. The `/mcp` command brings the connection back.

**If the policy can't be read, escalate.** For `Your organization's policy could not be read, so this session cannot run a turn.`, the remedy is to pass the error on to your administrator.

**If Claude Code exited over approval, nothing was applied.** Managed settings are settings that come from your organization. When they aren't approved, Claude Code prints `Managed settings were not approved; exiting without applying them.` and quits.

**If the message opens with `Claude Code can't start:`, look at your organization's model rules.** Two wordings point there. In one, the managed settings block the default model. In the other, the organization permits only the models named in `availableModels`.

The first two cases come with a command that you can run yourself. The last three trace back to your organization's policy or managed settings.